**Caching is on and working for my Claude API agent. Is there anything left to do about input tokens?**

Ask whether those tokens need to be sent at all. Prompt caching makes repeated tokens cheap, while progressive disclosure avoids sending unneeded ones in the first place. Under this input token management strategy, the model gets only essential context upfront, and everything else stays within reach in case it turns out to matter. It resembles briefing a colleague with just enough for the decision at hand. For example, an insurance agent could move a long underwriting manual out of its system prompt and behind a lookup tool. Each lookup costs a tool turn, so if most calls consult the manual anyway, leaving it in the cached system prompt is cheaper.